**Q: Do I need Redis or a database to remember which custom tool calls are pending? I'm adopting the Claude Managed Agents reference loop in Python.**

Not for tracking call state. The reference custom tool loop gets the state of each tool call from the session's own events, which is what lets it reconnect after a dropped stream or restart after a crash. Its working variables begin empty, and it reads the history when it starts:

```python
seen, calls, states, tasks = set(), {}, {}, {}
```

Two caveats apply. A tool that was running when the process died runs again, so make your tools safe to repeat. And if scripts can reach an API key, a Claude API access token or a self-hosted worker's cloud credentials, you need your own record of the user's approval, written before you send it.